**If I ask Claude for spend by team through the Payhawk plugin, Claude crunches the numbers itself in the chat, doesn't it?**

Not according to Payhawk. Its listing in the Claude marketplace says analytical questions are answered server-side by Payhawk's insights engine, so the analysis runs on Payhawk's side. The listing gives three examples of such questions: spend by team, trends and anomalies. It presents this as one of the capabilities for finance teams, next to closing the month, managing suppliers and purchase orders, and monitoring budgets, balances and upcoming payments. You ask the question in Claude in plain language, and the insights engine of the Payhawk spend management platform supplies the answer.